**Which credentials can bill a customer on the Claude API**

Suppose you replaced the operator service account of your OAuth app, and a background job still authenticates as the old one. If that account now operates no OAuth app, the job's attempts to bill customers are refused. An API key with no service account bound to it meets the same result. In Claude Platform linked billing (beta), a request must come from the app's operator service account or carry a customer's access token. Change the job's credential to one of those, because relinking the customer won't help. The error for this mistake is `403 user_profile_not_billable`.